**Q: I'm new to this, so bear with me. My guess is that with Claude's web search I still go find the search results myself, and then Claude just reads whatever I hand it. Is that how it works?**

No, finding the results is the part Claude takes over. Anthropic's March 20, 2025 description of web search, released with Claude 3.7 Sonnet, says: "Instead of finding search results yourself, Claude processes and delivers relevant sources in a conversational format." Once web search was switched on, Claude searched the web when applicable and worked the relevant sources into its reply. Information drawn from the web came with direct citations, so you could still check those sources yourself.